**New to this: what happens if I mistype the service account ID while updating a federation rule? Does the bad reference get saved?**

The request is rejected. The Claude API's beta Update Federation Rule endpoint (`POST /v1/organizations/federation_rules/{federation_rule_id}`) requires that any service account or workspace you reference exists in your organization, and it answers invalid references with a 400 error. You reference a service account in the rule's `target` object and a workspace in `workspace_id`. If an update that sets either of these returns 400, check that the ID is spelled correctly and that it belongs to your own organization.